"P0 - Critical", "P1 - High", "P2 - Medium" and "P3 - Low" are the only levels that the schema allows for a forwarded bug report in the email-agent demo of anthropics/claude-agent-sdk-demos. A bare "P0" or a word such as "Urgent" is not on the list. The restriction comes from the JSON schema keyword `enum`, set on the `priority` property in the `parameterSchema` of the TypeScript template `forward_bugs_to_engineering`, which defines a one-click chat action for sending bug reports to engineers.

```typescript
enum: ["P0 - Critical", "P1 - High", "P2 - Medium", "P3 - Low"]
```